**A background job finished while I was answering a different tool call. Should I save its result for the next `wait`?**

*I figured late results could only travel with a wait answer.*

They can go sooner. Any time an async tool loop on the Claude Messages API answers tool calls, the late results that are ready belong in the same `user` message. A late result is the final result of a call that you earlier answered as running.

Anthropic's Python tutorial lists the answers to the current response's calls first and the late results after them:

```python
add_results([*first_results, *late_results])
```

Here `first_results` and `late_results` are lists of `tool_result` blocks, and `add_results` is the program's own helper that writes them to `messages` as one `user` message.